**Sizing a batch of essay reviews**

A developer building a writing-feedback tool wants to send 25 student essays through an agent at once, one conversation per essay, on a single test machine. Some reviews run their commands right away, while others just sit there.

The machine runs the Docker Compose stack of self-hosted Claude Managed Agents, which is meant for development rather than production. That stack starts 10 workers. A worker is the part of the stack that runs a session's sandbox container, where the agent's tools execute, and it runs only one session's container at a time. With all 10 taken, the tool calls of any other session wait until a worker is free.

To see how full the pool is, list the sandbox containers:

```bash
docker ps --filter label=cma-server.sandbox
```

Ten containers in that list means that every worker is occupied.